**Can my MCP App show its own icon on Claude's Artifacts page?**

*Does the tile support custom branding, or is it text only?*

An icon is supported. After you mark a tool on your remote connector as a global entry point, which lets Claude list the MCP App on the Artifacts page, Claude can display an icon that you declare. It can appear in two places: on the app's tile, and over the open view, meaning the rendered instance of your app's UI. Choose an image that works in both spots. For text, Claude displays the marked tool's `title` together with the connector's name.